**Will the MCP file upload work change transports or how sessions behave? I maintain a server and want to know how deep this goes.**

It won't, at least under the group's charter. The Model Context Protocol (MCP) File Uploads Working Group explicitly places changes to the transport layer and changes to the session model out of scope. What it plans to specify instead is a minimal, schema-level way to declare file inputs on tool input schemas and elicitation request schemas, the wire encoding for the file content, and handling requirements for hosts. Widening that scope isn't something the group can do alone, since scope expansion requires Core Maintainer approval.